**The R7 fade pattern**

The R7 fade pattern belongs to the `k12-lesson-differentiation` skill, one of the agent skills for K-12 teachers in anthropics/k12-teacher-skills. In the tier documents of `differentiation.json` it is expressed through scaffold blocks, the support blocks placed just before a task. Task 1 gets a scaffold block, Task 2 gets a lighter one, and later tasks have no scaffold at all.